**In Claude Code's auto mode, the classifier decides on everything, including the `!` shell commands written inside my skills. Correct?**

Not since Claude Code 2.1.271. That release changed auto mode so that inline `!` shell commands in a skill or a slash command follow the default-mode permission rules instead of the classifier. Your permission rules are therefore what govern those commands first, even while the session is in auto mode. When no rule decides a particular command, it runs as a reviewed tool call. The change covers the inline `!` commands of both skills and slash commands.